**Q: I only need to read a few things from Zoom's REST API. Read-only calls work without logging in, don't they?**

They don't. The authentication-flows guide in the rest-api skill of the partner-built Zoom plugin, kept in Anthropic's knowledge-work-plugins GitHub repository, states that all Zoom REST API requests require OAuth 2.0 authentication. It makes no exception for reads, so your app has to obtain an OAuth access token first.

That guide covers the supported OAuth flows and when to use each one. For a complete implementation, it refers readers to a separate skill named zoom-oauth, which holds full code examples, token storage and production patterns.